**Computer use tool: who supplies what**

The computer use tool on Claude Platform splits the work in two. Its input schema is built into Claude's model, so the `tools` entry needs none and you can't modify it:

```json
{ "type": "computer_toolset_20260801" }
```

Execution belongs to your application, which provides four pieces: a display, handlers for each action, code that extracts and runs Claude's tool calls, and an agent loop that returns results and repeats. The tool isn't currently available in Claude Managed Agents.